**I call a few of srt's lower-level functions directly. Which ones take the filesystem lists straight from the config, and how does the Linux wrapper treat wildcards?**

In Anthropic Sandbox Runtime (srt), `getDefaultWritePaths()` and `expandWindowsFsPaths()` take the filesystem lists as configured.

`wrapCommandWithSandboxLinux()` works differently. It takes every path it is handed for a name, as bubblewrap, the Linux sandboxing tool that srt uses, does. It skips a string in `allowOnly` that has `*`, `?`, `[` or `]` and is not the name of a path by srt's existence rule. For an allow, that rule requires the path to be there as itself, with no symbolic link among the components from the first one holding such a character on.